A software company's marketing analyst faces a question that no single report settles. Leads fell last quarter, and explaining it means pulling ad results, checking website behavior and working out which channels get credit, one step after another.

Adspirer Marketing Analytics, a plugin in the Claude marketplace, includes an agent for work like this, named `adspirer-analytics-agent`. Adspirer's listing says it coordinates read-only marketing-analytics reporting, attribution and funnel diagnosis across ad platforms and web analytics. Attribution concerns where conversions are credited, and funnel diagnosis concerns where the path to a conversion drops off. The agent does this with the plugin's Analytics skills, among them `adspirer-analytics-cross-channel` and `adspirer-analytics-attribution`. The listing says to use it for multi-step read-only analysis, which matches the analyst's task, and her accounts are left unchanged.